**Can a report show only customer-paid requests?**

Selecting just the customer-paid usage with a query isn't possible for a Linked billing app in the Claude Platform OAuth beta, as there's no payer filter and no payer field in the Usage and Cost Analytics API. The available signal is a row that cost you nothing yet has a list price. On the cost endpoint, that's `amount` equal to 0 with `list_amount` greater than 0, which usually, though not always, indicates that the customer covered the whole row.